**Code review: a Managed Agents loop that quits early and fails on cleanup**

The TypeScript below drives a Claude Managed Agents session through the SDK's beta namespace. `stream` is the session's open event stream, `handle` is the author's event handler, and the user has asked for the session to be archived at the end.

```ts
for await (const event of stream) {
  handle(event)
  if (event.type === 'session.status_idle') break
}
await client.beta.sessions.archive(session.id)
```

*Comment 1: the break condition is too broad.* Sessions pass through idle for short-lived reasons: a gap between parallel tool executions, a pending `user.tool_confirmation`, or a `user.custom_tool_result` that has yet to arrive. This loop would exit in the middle of a turn. Check `event.stop_reason.type`, continue when it is `requires_action`, and break otherwise. The loop also needs an exit for `session.status_terminated`.

*Comment 2: the archive call races the status write.* The SSE stream delivers `session.status_idle` a little ahead of the status that the API returns for the session. Calling `sessions.archive()` or `sessions.delete()` straight after the break will sometimes fail with a 400 reading "cannot delete/archive while running." Poll `sessions.retrieve()` first, and skip the archive if the session still reports `running` after about 2 seconds. In that case let it settle or escalate.

The revised version:

```ts
for await (const event of stream) {
  handle(event)
  if (event.type === 'session.status_terminated') break
  if (event.type === 'session.status_idle') {
    if (event.stop_reason.type === 'requires_action') continue
    break
  }
}

let s
for (let i = 0; i < 10; i++) {
  s = await client.beta.sessions.retrieve(session.id)
  if (s.status !== 'running') break
  await new Promise(r => setTimeout(r, 200))
}
if (s?.status !== 'running') {
  await client.beta.sessions.archive(session.id)
}
```